**When to forward a queued user message**

Imagine tests running in the background while Claude reads and edits files through your other tools on the Claude Messages API. A user comment comes in. Sending it now, beside those tool results, has a drawback: the text that Anthropic recommends for prompting a reply has nowhere to go, and you often won't receive Claude's reply. If a delay is acceptable, there are two better moments: after Claude ends its turn, or after a response whose only call is `wait`, the async tools call whose answer carries that text.